**The unified HIPAA configuration for Claude Enterprise**

On Claude Enterprise plans, the unified HIPAA configuration is an organization setting that lets one Business Associate Agreement (BAA) with Anthropic cover several products together. It includes:

- Chat
- Claude Code (local mode), meaning Claude Code in the terminal and in the Code tab of Claude Desktop
- Cowork (local mode), meaning Cowork in Claude Desktop
- Unified Claude
- Claude Code cloud sessions, such as Claude Code on the web
- Scheduled tasks that run in the cloud
- Remote Control

Some features fall outside it. Cowork in the cloud is one example.

Two terms need care. "Unified Claude" is a product experience that combines chat and Cowork. The "unified HIPAA configuration" is the organization setting, and an organization can have that setting while leaving unified Claude off. The phrase "HIPAA-ready" also has a narrow meaning: the product is configured to support the organization's HIPAA obligations under the BAA. Responsibility for compliance stays with the organization.

Applying the configuration switches on no cloud feature. Unified Claude, cloud sessions, cloud scheduled tasks, and Remote Control come under the BAA only when two things are true: the configuration has been applied, and an Owner has the feature turned on.

For an organization coming from the chat-only HIPAA configuration, the prior state of each cloud feature matters. Cloud sessions, Remote Control, and cloud scheduled tasks remain on only where they were already on and available to members. A feature that was off, or was never set, is off afterward. Remote Control has a further dependency, since it stays on only if cloud sessions also stay on. Unified Claude begins in the off position.